Code that switches on a shipping speed needs Claude to return one of a few exact values. With structured outputs (JSON outputs or strict tool use), the schema can pin them down:

```json
{
  "type": "object",
  "properties": {
    "speed": { "type": "string", "enum": ["standard", "express"] },
    "version": { "const": 2 }
  },
  "required": ["speed", "version"],
  "additionalProperties": false
}
```

Strings, numbers, booleans, and nulls qualify as fixed values, while an enum of complex types gets a 400 error. The keywords doing the work are `enum` and `const`, which the output matches exactly. Claude 5.5 and earlier models have some different rules and limits.